**Q: Does Claude in Chrome just dump raw specs, or does it help me choose?**

It helps you choose. The comparison that Claude in Chrome drafts is a Google Doc that highlights which product wins each category, and Claude gives a quick recommendation as well. In a four-laptop comparison, for instance, each row such as processor, storage or weight has its winner marked. The recommendation can then weigh trade-offs: the MacBook Pro 14" took the most categories but cost more than the others, while the ThinkPad X1 Carbon was lighter and was suggested for someone who puts portability first.